The query parameter `include_inherited` accepts only a boolean on `/v1/organizations/workspaces/{workspace_id}/rate_limits`, the workspace list endpoint of Claude's Rate Limits API (Admin API). It can be left out, in which case it is `false` and the response contains just the workspace's overrides. Setting it to `true` adds the values inherited from the organization. Anything that isn't a boolean causes the request to fail with a 400 error.